# Decision guide: built-in web tools or your own MCP server?

Agents on a self-hosted Claude Managed Agents server can get web access in two ways: through the built-in `web_search` and `web_fetch` tools, or through an MCP server that you provide. The choice depends on who may see search queries and URLs.

**Choose the built-in tools when:**

- Agents have to research a topic or consult current documentation.
- You are moving agents off the hosted service and want their web access to carry over.

**Choose your own MCP server when:**

- Search queries and URLs must stay under your control.

The built-in tools cannot meet that last requirement because of where the text travels. Queries and fetched URLs can carry session content to the search service used by your inference provider and to the sites that an agent opens.

Domain lists do not close this gap. The settings `web_tools.allowed_domains` and `web_tools.blocked_domains` list the domains that agents are limited to or blocked from, but neither one limits search queries. Every query still goes to the search service, however short the list of allowed domains is.

**Add approvals when oversight is the goal.** Permission policies in Claude Managed Agents can require approval before an agent searches or fetches. This suits a team that accepts the built-in tools but wants a checkpoint ahead of each action.

| Need | Option |
| --- | --- |
| Research or current documentation | `web_search` and `web_fetch` |
| Web access kept after leaving the hosted service | `web_search` and `web_fetch` |
| Approval ahead of a search or fetch | Permission policy |
| Queries and URLs under your control | Your own MCP server |